Finding out from code which Claude models are available takes a request to the `/v1/models` path of the Claude API. An application that shows its users a menu of models, for example, could fill that menu from this call:

```
GET https://api.anthropic.com/v1/models
```

What comes back is a listing of the available models and details about them. The endpoint that supplies this listing is called the Models API.